**Default profile on a Claude Desktop bootstrap server**

A bootstrap server, the self-hosted HTTPS endpoint that supplies Claude Desktop configuration, may return a single default profile to every entitled user. That is a valid design. The response should be keyed on the caller only when configuration needs to differ, meaning where per-user credentials, model allowlists, or telemetry attribution call for variation by user or group.